**Createafileexport and Getfileexportstatus**

`Createafileexport` and `Getfileexportstatus` are the two operations under the Export tag of the Zoom Docs API. `Createafileexport` creates a file export with a POST to `/docs/exports`. `Getfileexportstatus` gets the status of an export with a GET to `/docs/exports/{exportId}/status`, where `exportId` identifies the export. The Zoom plugin's Zoom Docs reference in Anthropic's knowledge-work-plugins repository spells both IDs with only the first letter capitalized:

```
POST /docs/exports                     Createafileexport
GET  /docs/exports/{exportId}/status   Getfileexportstatus
```